**How do I point ultrareview at a GitHub PR?**

Pass the PR number to the command. Ultrareview is Claude Code's research-preview cloud code review, and for a pull request on `github.com` it looks like this:

```text
/code-review ultra 1234
```

That reviews pull request 1234 instead of your local branch. The bare number isn't the only accepted form: `#1234`, `PR 1234` and a pasted PR URL all work too.

Pasted URLs have one restriction. The URL must point to the repository in your current directory, so you can't paste a link to a pull request from a different repository than the one you're working in.